**Q: The cert on our mail server is issued for `smtp.example.com`, but I put the short alias `mailhub` in the config. Self-hosted Managed Agents is refusing it. Do I need a new certificate?**

No, a settings change is enough. A self-hosted Claude Managed Agents server reports this case as:

```text
the certificate is not valid for the configured host
```

The configured host is the value of `mail.host`, and it has to be a name that appears on the mail server's certificate. Replace `mailhub` with `smtp.example.com`, then restart the server. The message shows in the server log and in the output of `check-mail`. Your server also needs to reach that host directly on `mail.port`.